Quotation marks protect text values in the YAML settings file of a self-hosted Claude Managed Agents server. Any text that looks like a number or a boolean needs them, as in `"0123"`. An unquoted value of that kind has two possible consequences. The server might not start, or Helm, which carries the settings on Kubernetes, might alter the value without raising an error.